The most complete view of a Claude request covers client tools run by the tool runner as well as server tools run by the API, all in a single trace. Neither OpenTelemetry option on Claude Platform delivers that alone, because the first comes from Anthropic SDK spans and the second from Claude API spans. Getting the union of the two means setting up SDK tracing together with API tracing, although each can also be used separately.